**Editing the manifest so Claude cannot delete mail**

An administrator who wants to keep Claude for Outlook from deleting users' mail edits each manifest URL that begins with `https://pivot.claude.ai/?`. Placement depends on the URL. One containing a `#` gets the new text ahead of that character, and any other gets it at the very end. One that already lists disabled features gets another entry in that list, giving for example `disabled_features=thumbs,mail.delete`. In the cases with no existing list, the text to insert is `&amp;disabled_features=mail.delete`.